**Q: We tried the quick setup and now want this in production, maybe on Bedrock. Where do we start?**

Switch to the manual setup of Claude Code for GitLab CI/CD (beta). It is recommended for production, and it suits teams that want more control or need enterprise providers. The first step is configuring provider access:

- **Claude API**: create `ANTHROPIC_API_KEY` and store it as a masked CI/CD variable.
- **Amazon Bedrock**: configure GitLab-to-AWS OIDC and create an IAM role for Amazon Bedrock.
- **Google Cloud's Agent Platform**: configure Workload Identity Federation from GitLab to GCP.

After provider access come project credentials for GitLab API operations, the Claude job in `.gitlab-ci.yml`, and optionally mention-driven `@claude` triggers.